# How the Sample Hiring Report in the Chief of Staff Agent Example Ends

The anthropics/claude-cookbooks repository contains a chief of staff agent example for the Claude Agent SDK. Among its files is `claude_agent_sdk/chief_of_staff_agent/output_reports/hiring_decision.md`, a sample output report that weighs whether TechStart Inc should hire three senior backend engineers. TechStart Inc is a made-up company, and every figure in the report is sample data.

The report's final recommendation includes a decision framework with three tiers, each an explicit list of conditions under its own heading: "GO if", "PAUSE if" and "ABORT if". Six kinds of signal feed those lists:

- revenue growth, measured month over month (MoM)
- cash, either as a balance or as runway, the number of months the money lasts
- management hiring
- fundraising progress
- customer churn, meaning the loss of customers
- retention of key engineers

Some signals recur with different thresholds. Revenue growth appears in all three tiers: above 12% MoM in July and August for GO, below 10% for 2 consecutive months for PAUSE, and negative for ABORT. Runway below 15 months is a PAUSE condition, and runway below 12 months is an ABORT condition.

Three closing parts follow the framework. The first gives expected outcomes by quarter, covering Q3 2024, Q4 2024 and Q1 2025. The second lists immediate action items in three groups titled "This Week", "Next Week" and "Within 30 Days". The third offers seven key takeaways for leadership, including "Management Matters", which holds that an Engineering Manager hire is essential before scaling.